**`effort` inside a session's `model` override (Claude Managed Agents)**

`effort` is an optional key of the `model` object (`{id, speed?, effort?, inference_geo?}`) in Claude Managed Agents, a beta feature. When a session is created with `agent_with_overrides`, the form of the `agent` field for session-local changes, an `effort` placed inside its `model` override is applied. The agent's own `effort` is not carried over. A `model` override that has no `effort` therefore runs at that model's default effort level.

```json
{
  "agent": {
    "type": "agent_with_overrides",
    "id": "agent_abc123",
    "model": { "id": "claude-opus-5-6", "effort": "<effort level>" }
  },
  "environment_id": "env_abc123"
}
```